Two developers at an agency tried Anthropic's example container for Claude Code and want the same thing in their own projects. Lena's Go service has no container setup yet. Tom's Rails app already has a dev container, an isolated Docker environment that his editor connects to, and he doesn't want to replace it.

Lena should copy the `.devcontainer/` directory from the `anthropics/claude-code` repository into her own repository, then adjust the Dockerfile for her toolchain. That gives her the reference configuration as a starting point, with the caveat that it is a working example and not a maintained base image.

Tom has a lighter route. He can add only the Claude Code Dev Container Feature to the setup he already has. The feature installs Claude Code into any dev container, and it always installs the latest Claude Code release.